**Q: What problem are Claude Dashboards and Claude Motion supposed to solve? Our analysts already write queries, and we already have slides.**

Anthropic's explanation, given when it announced both betas on October 8, 2026, is that asking questions about company data usually means filing a ticket or writing SQL, and that ideas which would land better in motion usually end up as another static slide. In its words, "So people wait, or skip it." With Claude Dashboards and Claude Motion, a person asks for the dashboard or the animation itself and can see how Claude made it. Each chart shows the query behind it, and each animation is built as code that can be edited. Claude makes the first version, and the user decides what gets shared.